**Q: Need to stop span deliveries to one destination. We're on Google Cloud, Anthropic managed. What's the curl?**

Use the beta Update a Telemetry Destination operation. On Google Cloud (Anthropic managed), the curl pattern is:

```bash
curl https://claude.googleapis.com/v1/projects/$ANTHROPIC_GOOGLE_CLOUD_PROJECT/locations/global/claudeOrganization/invoke/v1/organizations/telemetry_destinations/$DESTINATION_ID \
    -H 'Content-Type: application/json' \
    -H 'anthropic-version: 2026-10-21' \
    -H "Authorization: Bearer $(gcloud auth application-default print-access-token)" \
    -d '{}'
```

The `{}` is a placeholder that you have to fill in, because an update must send at least one field. For your case, replace the last line with:

```bash
-d '{"state": {"type": "disabled"}}'
```

That stops deliveries to the destination. Spans produced while it is disabled aren't delivered later. Sending `{"state": {"type": "enabled"}}` starts deliveries again. If you get a 409 `conflict_error`, another request changed the destination during your update, so read it again and retry.